**No early warning from the Claude CLI or the C# SDK**

A non-streaming request for 50,000 output tokens raises nothing up front when it's sent from the Claude CLI or from the C#, Java or PHP SDK, for the models in Anthropic's Claude models list. It simply proceeds until its timeout. Rust and Go handle it differently and give an error for anything over 21,333, read from `max_tokens` in Rust and from `MaxTokens` in Go. The Claude API doesn't enforce that number.